A real clock skew is something a plant's IT should hear about. So when the time configuration declared for a system says one thing and the observed data shows another, the skills in Anthropic's Claude for Manufacturing plugin are told to report the conflict instead of choosing either side. The instruction is part of the guidance on time in the plugin's shared file, `absent-is-not-zero.md`.